**Postmortem: the experiment that never showed up in our eval report**

*What happened.* Our support bot runs on Claude, and we measure it with an eval built through `/claude-api build-eval`. Each version of the app under test is a *variant*, stored in its own directory. On Tuesday we tested a shorter system prompt, ran every case, and rebuilt the report. The report listed only the baseline, and the builder printed no error.

*Cause.* We had saved the run in a directory called `v1-short-prompt`. The report builder picks up a directory only when its name is exactly `baseline` or `v<N>`, for example `v1` or `v2`. It passes over every other name without comment.

*First fix.* Renaming the directory to `v1` brought the scores back, but the Harness Changes panel, which explains what differs from the baseline, was blank. The directory held only the runner's output. From the moment a `v1/` exists, the non-baseline files (`change.md`, `change.patch` and the before/after snapshots) matter, and leaving them out is another silent failure: the report builds and the panel stays empty.

*Second fix.* We added those files and moved the friendly name to the place where the builder looks for it, the top of `change.md`:

```markdown
Short prompt: cut the tone examples from the system prompt

The examples appeared to lengthen replies without improving them.
```

The first non-heading line of that file became the one-line description of `v1`.

*Follow-up question.* A teammate asked whether we also needed `summary.json`. We did not, because it is optional, and in its absence the builder falls back to the first line of `change.md`.

*Action items.* Directories carry numbers only, names go in `change.md`, and whoever adds a variant opens the Harness Changes panel before sharing the report.